Advisor, the Claude Managed Agents feature that gives a session something to consult during a turn, brings two concepts with it. One is consultation threads. The other is the form of delivery, which is either plaintext or redacted. A developer who enables the feature with `advisor: {type: "enabled", model}` inside `multiagent` should be aware of both delivery forms and should not assume that everything from the advisor comes as plaintext.